**We're replacing an agent. How can I block fresh sessions on the old one but let in-flight work finish?**

Archive the old agent. In Claude Managed Agents (beta), archiving means new sessions can't reference the agent, while existing sessions continue to run. In Python:

```python
archived = client.beta.agents.archive(agent.id)

print(f"Archived at: {archived.archived_at.isoformat()}")
```

The response carries the archive timestamp in `archived_at`, named `archivedAt` in Java and PHP and `ArchivedAt` in C# and Go. Be certain before you call it, because archiving cannot be undone. The agent becomes read-only, and the API rejects any later updates to it. Point your session-creating code at the replacement agent's ID first.